The `content` of a Claude API response is the first stop when you debug thinking, the reasoning Claude does before it answers. Look there for blocks whose type is `thinking`, and read `usage.output_tokens_details.thinking_tokens` for the share of output tokens that went to reasoning. Together these show whether Claude thought. The next stop is the Models API: its `capabilities.thinking.types` field shows which thinking type values the model accepts, so you can compare them with the type in your request.